`for users.Next()` is the loop header for a Claude Admin API auto-pager in the Go SDK, where `users` is the value returned by `ListAutoPaging`. Each pass advances to another item, which `users.Current()` reads. Once the loop has ended, `users.Err()` is checked for a failure:

```go
users := client.Beta.Organization.Users.ListAutoPaging(ctx, anthropic.BetaOrganizationUserListParams{Limit: anthropic.Int(10)})
for users.Next() {
	user := users.Current() // ...
}
if err := users.Err(); err != nil { /* handle */ }
```